A brewery's monitoring dashboard tracks error rates for prompt checks and tool call checks, and both are green. The upload path, added later, has no alert. One afternoon all checking of staff Claude requests stops.

The service is an AI security server for Inference hooks, offered only to Claude Enterprise organizations. Prompt, tool call and file frames all feed one circuit breaker, which stops enforcement after sustained webhook failures attributable to the server. Failures on any frame type count, so failed file frames alone can halt the checks on prompts and tool calls. While it is tripped, the failure handling setting applies to every request.

The developer should alert on timeouts, non-200 responses and malformed bodies across all three frame types. The test prompt from **Test connection** is the exception: it doesn't count toward the breaker.